Sofia maintains an open-source charting library and runs Claude Managed Agents sessions against its GitHub repository to triage issues. The repository is public, yet she generated a GitHub token just to attach it to a session, and rotating that token has become a chore.

She can drop the token for this repository. Version 1.32.0 of the Anthropic CLI (`ant`), released on 2026-09-10, added support for mounting public GitHub repositories in Managed Agents sessions without an `authorization_token`. Mounting makes the repository available inside the session. The change covered public repositories, so it does not extend to her private ones. With 1.32.0 or later, she leaves `authorization_token` out when mounting the charting library. That version also added auto mode tool permissions for Managed Agents, an option to review while she updates her agent's configuration.